While reviewing a junior developer's pull request for an online auction app, Helen finds event handlers that update the participant list directly, run a long calculation, and shut the Zoom library down on error. She needs to explain what is wrong.

Callbacks in the Zoom Video SDK for Windows execute on SDK threads, not on the application's main thread. The Zoom plugin's video-sdk/windows skill draws four rules from that. Heavy operations don't belong in callbacks. `cleanup()` must not be called from within a callback. Data bound for the UI thread should travel through thread-safe queues. Shared state should be accessed with mutexes.

Applied to the pull request, the calculation and the `cleanup()` call move out of the callbacks, screen updates go through a thread-safe queue, and the participant list gets a mutex.